Try `claude-opus-5-5` first, and turn to `claude-opus-4-8` only on a refusal. The Python SDK code below does that, then prints `response.model` for whichever response came last.

```python
def send(model, messages, token=None):
    return client.beta.messages.create(
        model=model,
        max_tokens=1024,
        cache_control={"type": "ephemeral"},
        messages=messages,
        fallback_credit_token=token or anthropic.omit,
        betas=["fallback-credit-2026-07-01"],
    )


response = send("claude-opus-5-5", messages)
details = response.stop_details
if details and details.type == "refusal":
    response = send("claude-opus-4-8", messages, details.fallback_credit_token)
print(response.model)
```

The condition confirms that `details` exists before reading its `type`. Passing `details.fallback_credit_token` to the second call is what redeems fallback credit, the Claude Messages API beta that makes such a retry cheaper.